On the wall monitor of her operations team, Hannah shows live progress for long `claude -p` jobs. When Claude delegates something, she wants a new row to open and fill in as the work happens. She doesn't know how to tie incoming messages to the right row, or whether they come live at all.

Claude Code's `stream-json` output supports this. When Claude calls the Agent tool from the main conversation, the subagent's messages carry the ID of that Agent `tool_use` block in their `parent_tool_use_id` field, and they arrive while the subagent works. When Claude calls the Skill tool for a forked skill, a skill that runs in a subagent, the messages carry the ID of that Skill `tool_use` block and arrive while the skill works.

Hannah can open a row keyed by the tool call's ID and append every message whose `parent_tool_use_id` matches it.